`waypoints/04_protocol_operations.md` is the file that Claude creates in Step 4 of the clinical-trial-protocol skill in Anthropic's anthropics/healthcare repository. It contains protocol Sections 8-11 only. Claude generates Section 8, then Section 9 using the sample size calculation results, then Sections 10 and 11, writes them all to the new file and confirms that creation succeeded. The final concatenation of all protocol sections is left to Step 5.